**Q: I believe the initiating-coverage skill values bear, base and bull cases with probabilities attached, not just a single forecast. Can you confirm?**

Confirmed. The scenario-based valuation in the Task 3 workflow (equity-research plugin, Anthropic's anthropics/financial-services repository) lays out bear, base and bull cases. Each case has a probability, a revenue CAGR (compound annual growth rate), an EBITDA margin, a DCF (discounted cash flow) value, a comps multiple and a weighted-average value. Below the table, the workflow reports a probability-weighted expected value. The template's example assigns 20% to the bear case, 60% to the base case and 20% to the bull case, paired with illustrative revenue CAGRs of 18%, 25% and 32%.